**Q: Tagging in the Readwise plugin for Claude only applies to whole documents, correct? I assumed individual highlights can't be tagged.**

A: That assumption is mistaken. The Readwise plugin for Claude can tag both documents and highlights in Reader, and it can remove tags from either. Five tools manage tags:

```
reader_list_tags
reader_add_tags_to_document
reader_remove_tags_from_document
reader_add_tags_to_highlight
reader_remove_tags_from_highlight
```

One pair works on documents: `reader_add_tags_to_document` and `reader_remove_tags_from_document`. A matching pair works on highlights: `reader_add_tags_to_highlight` and `reader_remove_tags_from_highlight`. The fifth tool, `reader_list_tags`, lists tags. So if you want to label a single highlight instead of the document it sits in, `reader_add_tags_to_highlight` is the tool with that job.